A .NET developer who wants to call Claude from C# needs one package and one namespace to get a client object. Anthropic publishes an official SDK for the language under the package name `Anthropic`, and the class that talks to the Claude API is called `AnthropicClient`. Importing it takes the directive `using Anthropic;`, and adding the package to the project takes this command:

```bash
dotnet add package Anthropic
```